**Splitting research between a cheap worker and a capable lead in Claude Managed Agents**

Claude Managed Agents (beta; the Python SDK sets the `managed-agents-2026-04-01` header on `client.beta.agents.*` and `client.beta.sessions.*` calls) lets a coordinator agent delegate to other agents inside one session. Each delegated agent runs in its own thread, an isolated event stream with its own history, model, prompt and tools.

Research suits a two-tier design because most of it is searching, reading and extracting, which consumes many input tokens and needs little hard reasoning. A worker such as "Web researcher" on `claude-haiku-5-5` does that reading, while a lead on `claude-opus-5-6` plans the work, verifies the findings and writes the synthesis. Both agents come from the same call, `client.beta.agents.create(...)`.

Two text fields define the worker. Its `description` says what it is and how to brief it:

```python
description="Fast, low-cost, read-only researcher. Give it one well-scoped question; it searches, reads, and reports findings with sources."
```

Its `system` prompt is deliberately narrow:

```python
system="Answer exactly the question you are given. Search and read as much as you need, then report concise findings with a source URL or file path for every claim."
```

The description tells whoever delegates what kind of task to send, and the system prompt tells the worker what to send back. A URL or file path on every claim gives the lead something concrete to check.

Checking is not delegated. The lead reserves verification and the final synthesis for itself. It can also spawn a copy of itself, through the roster entry `{"type": "self"}`, but its prompt limits that to a sub-analysis that needs its full capability. Ordinary reading questions go to the Claude Haiku 5.5 worker, whose tokens are billed at that model's own rates.